As the Model Context Protocol (MCP) project grows, its governance processes and community values need to be refined, written down, and looked after, and revisions to the governance documentation need one place where they are handled. The body chartered for that mission is the Governance Working Group, one of MCP's Working Groups, which serves as the single home for such revisions.